Jonas is writing the failure handling for a tool that edits his company's Claude API environments. His first draft branches on the HTTP status alone, which lumps several different problems together under 400.

The Claude API's beta Update Environment method, `POST /v1/environments/{environment_id}`, reports its specific causes as the value of `error.details.error_code` in the response body. The codes are:

- `claude_code_key_creator_not_member` (HTTP 400)
- `organization_on_hold` (HTTP 400)
- `environment_archived` (HTTP 400), when the environment is archived
- `invalid_config_type_change` (HTTP 400), when `config.type` differs from the stored type
- `environment_update_disabled` (HTTP 403), when Anthropic has turned off updates for the organization

Jonas should branch on that field and keep a fallback case, because the method, like any other in the Claude API, can also return the general HTTP errors.